**MCP Connector credential type (Claude Tag)**

**MCP Connector** is one of the values for the **Credential type** field on Claude Tag's custom connector form. It connects a custom MCP server either through an admin's one-time sign-in or through fixed headers that carry an API key or token, and no plugin is involved. Servers that need a credential type other than those two are connected differently: a plugin declares the server, and a custom connector holds the credential.